A `str_replace` call in the Claude API memory tool swaps `old_str` for `new_str` inside the file at `path`. Your application performs the edit, since the tool is client-side. `new_str` is optional, and leaving it out deletes `old_str` with no replacement. On success the recommended result is `"The memory file has been edited."` followed by a snippet of the edited file with line numbers.

```json
{
  "command": "str_replace",
  "path": "/memories/preferences.txt",
  "old_str": "Favorite color: blue",
  "new_str": "Favorite color: green"
}
```